Attendees who already have an eval can sweep it live in either of two setups: copying `.claude/skills/eval-audit-and-sweep/` into their repo, or starting Claude Code in the workshop folder and using `--add-dir` to bring the eval in. The suggested prompt tells Claude to bypass the audit, locate the eval entrypoint, patch in thinking and effort knobs, check the model list and trial count with the user, run the whole grid and generate the plots. In the Code with Claude workshop "Picking the Right Model", this path is called Option A.